`openssl req` and `openssl x509` together renew the server certificate of a Claude Platform MCP tunnel (research preview) on Docker Compose without programmatic access. The first builds a certificate signing request (CSR) from the existing key, and the second signs a 90-day certificate with your CA. Work inside `mcp-tunnel/`, and export `TUNNEL_DOMAIN` first if the shell is fresh.

```bash
export TUNNEL_DOMAIN=YOUR_TUNNEL_DOMAIN_HERE
openssl req -new -key data/tls.key -out /tmp/server.csr \
  -subj "/CN=${TUNNEL_DOMAIN}"
openssl x509 -req -in /tmp/server.csr \
  -CA data/ca.crt -CAkey data/ca.key -CAcreateserial \
  -out data/tls.crt -days 90 \
  -extfile data/tls.ext
```